**Q: Looking at our bill, even one-line pleasantries to Claude Fable 5.2 seem pricier than I'd expect. We're on the default effort. Is there a prompt trick to cut that?**

Lower the effort for those turns instead. The default on the Claude API is `high`, and at `high` and above Claude Fable 5.2 thinks before almost every reply, even a reply to a greeting. That can make basic requests start slowly or cost more.

A prompt trick is unlikely to help. In Anthropic's testing, an instruction to answer directly without deliberating didn't stop Claude Fable 5.2 from thinking at `medium` and above. Effort is the setting that controls how much the model thinks, so route easy turns to a lower level.